**Q: How do I restrict which sites my agent can search and fetch when the sandbox is on our own infrastructure?**

Use the domain list on each tool. In Claude Managed Agents (beta), the web tools, `web_search` and `web_fetch`, run on Anthropic's servers even when the agent's sandbox is self-hosted. Your firewall therefore has no say over them.

The setting is `allowed_domains` (Java, PHP: `allowedDomains`; C#, Go: `AllowedDomains`), and the recommendation is an allowlist on each tool. For `web_fetch`, list only the sites the agent needs. For `web_search`, list the sites you want results from.